**Q: Okay, my Ruby code spotted a tool result with `is_error` set. Must I halt there, or can the agent keep going?**

Either is valid with the Claude Ruby SDK's tool runner (beta). You make the choice after `runner.next_message` returns, while the failed result is still the last entry in `runner.params[:messages]` and has not been sent.

Raising ends the loop on the spot. Logging and carrying on lets the next request deliver the error to Claude, which then handles it:

```ruby
if block[:type] == :tool_result && block[:is_error]
  # Stop the loop
  raise "Tool failed: #{block[:content]}"

  # Or record it and let Claude deal with it
  # logger.error("Tool error: #{block[:content]}")
end
```

Passing errors back to Claude is what the runner does by default, so the logging option only adds visibility.